**Q: I heard Thomson Reuters handed Cowork to everyone in the company as soon as it could get access. Did it really go that fast?**

No. When Cowork, Anthropic's product that lets Claude work with local files and complete tasks autonomously, became available in early access, Thomson Reuters held off on an enterprise-wide push. CTO Joel Hron told Anthropic that the company saw Cowork as a natural extension of its Claude Enterprise investment and piloted it with a small group of employees who were already sophisticated Claude users. In his words, "That gave us a controlled way to evaluate how agentic workflows perform against real enterprise tasks."